**Tracing a figure back to where it came from**

A market brief lands in Elliot's folder the day before he presents it to his consulting client. It includes a growth percentage, a launch date and a quote from a named executive. He doesn't remember seeing the quote anywhere.

To verify facts and figures in a Claude Cowork deliverable, start by asking Claude to identify the documents it pulled from, then check those documents yourself. Elliot writes, "Which documents did you use for the growth figure, the launch date and the quote?" He opens each one and compares it with the brief.

A specific date, name or quote that can't be traced to an input is a warning flag. The percentage and the date match his files. The quote appears in none of them, so Elliot treats it as possibly made up and keeps it out of the presentation.